**Q: As far as I know, changing conversations in Claude Code means quitting and relaunching with a flag. Is there really nothing quicker?**

Quitting isn't necessary. The `/resume` command switches to a different session from inside an active Claude Code session. Type it at the prompt of the conversation you're in:

```text
/resume
```

It is the in-session counterpart to the shell commands `claude --continue` and `claude --resume`, which you use when launching Claude Code. A session is a saved conversation tied to a project directory, and because Claude Code saves sessions continuously to local transcript files, the one you switch away from remains available to resume.